New pieces of thinking and new pieces of answer text sit in different fields when a Python program iterates events from the Claude API's `client.messages.stream()`. Answer text is read from `event.delta.text` when the delta's type is `"text_delta"`. Thinking is read from `event.delta.thinking` when the type is `"thinking_delta"`. Both arrive inside events of type `content_block_delta`.

```python
# stream comes from client.messages.stream(...)
for event in stream:
    if event.type == "content_block_delta":
        if event.delta.type == "text_delta":
            print(event.delta.text, end="", flush=True)
        elif event.delta.type == "thinking_delta":
            print(event.delta.thinking, end="", flush=True)
```